**We parallelized our Claude API product-review tagging job and it got faster up to a point, then stopped improving. Why, and what else is there?**

Check your rate limits first. Running independent tasks concurrently is one lever for a job that must finish sooner, and once you use it, rate limits become the bound on how fast the job goes.

The other lever is packing, which means putting several items into one request, such as a group of reviews instead of a single one. Packing is more than a transport detail: it changes what the model reads. Run the packed version through your eval and confirm that tagging quality held before you treat the earlier finish as a win.